**Glossary: terms used when prompting Claude for frontend design**

**AI slop.** The name users give to the generic look of interfaces that models produce without guidance. Claude Opus 4.5 and Claude Opus 4.6 can build complex, real-world web applications with strong frontend design, yet an unguided model may still default to generic patterns.

**`<frontend_aesthetics>`.** The tag around Anthropic's sample system prompt snippet for better frontend design. Placed in the system prompt of a Claude API request, it asks for creative, distinctive front ends that "surprise and delight".

**On distribution.** The snippet's phrase for the generic outputs toward which, it tells Claude, Claude tends to converge.

**Generic AI-generated aesthetics.** A list of four things that the snippet tells Claude to avoid:

```text
- Overused font families (Inter, Roboto, Arial, system fonts)
- Clichéd color schemes (particularly purple gradients on white backgrounds)
- Predictable layouts and component patterns
- Cookie-cutter design that lacks context-specific character
```

**Convergence across generations.** The habit of making the same common choice each time a new design is requested. The snippet cites Space Grotesk as its example, a font that isn't among those named on the overused list. As the remedy, Claude is asked to switch between light and dark themes, to change fonts and aesthetics, and to take unexpected decisions that feel designed for the context at hand.

**Frontend-design skill.** A further reference beside the snippet. Its full definition is `plugins/frontend-design/skills/frontend-design/SKILL.md` in the `anthropics/claude-code` repository on GitHub.